A document control clerk reads that a quality page from the Claude for Manufacturing plugin "attaches the NCR" and goes looking for a newly uploaded file. There is none. On the plugin's command-center pages, the summary pages that its runs feed, attachments are references, not uploads. "Attaches the NCR" means that the page carries the identifier of the NCR (the nonconformance write-up) and enough of it to be useful, so that a reader can find the full record. Nothing is uploaded anywhere. The plugin spells this out because the phrase, read literally, would describe a write into an external system, and Microsoft 365 is read-only by default for the plugin. The clerk should use the identifier on the page to locate the full record.